**`desktop_extension_uploaded` (Claude Compliance API)**

The `desktop_extension_uploaded` activity in the Claude Compliance API feed, `GET /v1/compliance/activities`, records the upload of a desktop extension. The upload can be global, performed by an admin, or org-scoped, performed by an org owner. Its fields include `extension_id`, a string that identifies the extension, and `version`, the version string taken from the extension's manifest. An optional `attestations` array can also be present on the activity.